**Getting grades that an eval script can always read**

An eval runner has to parse every verdict that its Claude judge returns, and a verdict usually includes a written explanation. Telling the judge in plain words to answer in JSON leaves that explanation free to carry unescaped quotation marks, and the resulting parse failures are frequent enough to be a real problem. The better route is structured outputs: supply a JSON schema through `output_config.format` on the judge call. Check that `stop_reason` equals `end_turn`, because that is the condition under which the parse is deterministic.